The Federal Register API is a free public endpoint that is always available and requires no MCP connector, according to the cold-start-interview skill of the regulatory-legal plugin (anthropics/claude-for-legal). The skill says the plugin's core features work with free feeds, meaning this API, and file access alone. It also says that the Federal Register combined with manual paste covers US federal coverage, while paid feeds add enrichment and alert import.